Approval of an enterprise Agent Skill, a directory of instructions for Claude, rests on several conditions set in the create and review step. The author follows Skill authoring best practices. A security review is carried out using the review checklist, which covers items such as scripts, network calls, and hardcoded credentials. An evaluation suite is required before approval. Separation of duties also applies, so authors should not act as their own reviewers.